AWS re:Post is the place to visit for community-based support with Claude in Amazon Bedrock. It serves people who use Claude through Bedrock and want help from a community. AWS re:Post stands beside the direct routes for customer support inquiries about Claude in Amazon Bedrock, which are AWS Support and the customer's AWS account manager.